An airline catering supplier wants to know which carrier an incoming agent works for. One engineer has spent an afternoon trying to decode the letters at the end of a URL in the token, hoping that they spell out a company name or region.

Nothing can be read from them, because that ID is opaque. The token is a workload authorization grant from Claude Managed Agents (in beta, available by request), and Anthropic identifies the customer organization in two claims:

```json
{
  "iss": "https://identity.anthropic.com/issuers/iss_abcdefghijklmnopqrstuv",
  "tenant": "iss_abcdefghijklmnopqrstuv"
}
```

`iss` is the customer's issuer URL, and `tenant` repeats the ID at its end. To map a grant to a carrier, the supplier stores the full issuer URL with that customer's account and checks `iss` for an exact match. It can also consider requiring `tenant` to match.